Position zero of a Claude response is not guaranteed to hold text. With the Anthropic PHP SDK, a request with extended thinking enabled can return a `ThinkingBlock` ahead of the answer, and asking any first block other than a `TextBlock` for `->text` throws. Code should therefore iterate and let a type test decide which blocks to read. That test is `$block->type === 'text'`.

```php
// Throws if the first block is not a TextBlock:
// echo $message->content[0]->text;

$reply = '';
foreach ($message->content as $block) {
    if ($block->type === 'text') {
        $reply .= $block->text;
    }
}
```